**Telling a last refusal from a busy fallback model**

Two stories can end with the same declined Claude API response after fallback was configured. In the first, each model was tried and said no, and the caller holds the refusal of the last one. In the second, the model meant to take over hit a rate limit or was overloaded, which are only some of the situations where no fallback runs. For the first story, the last model's name is in `model`. For the second, a model is named in `stop_details.recommended_model`.